# Decision guide: repairing `/usr/libexec/claude-desktop-ssh` on a Claude Desktop SSH host

On a Linux host with preinstalled programs, Claude Desktop runs its remote server and Claude Code for SSH remote sessions from `/usr/libexec/claude-desktop-ssh`. The required state is strict. Root owns both files and each folder above them, no group or other account can write to any of them, and SSH users can enter the folders and read and run the files. Both programs are regular files with no setuid bit, setgid bit or file capabilities, and there are no symbolic links at or inside the folder.

When an owner, mode or checksum is wrong, work as root on the host and choose the repair by where the fault is.

| Where the fault is | What to do |
| --- | --- |
| One of the two program files | Delete the file and install it again. |
| `/usr/libexec/claude-desktop-ssh` or a folder inside it | Note which versions the folder holds, delete the folder, and install each of those versions again. |
| A folder above `/usr/libexec/claude-desktop-ssh` | If root doesn't own it, or another account can write to it, treat the host as compromised. |

Deleting a file may look excessive next to `chown` or `chmod`, but those commands alone don't close the problem. Another account could have opened the file for writing while the owner or mode was wrong, and that account can still change the contents after the permissions are corrected.

Three steps follow any replacement:

1. Check owners, modes and checksums again.
2. List the programs that still run from the folder.
3. As root, end every program whose line ends in `(deleted)`, for example with `kill`, and leave the rest running.

Ending a program also ends the work that runs under it.